**Q: Been hunting through Claude for Android for a way to claim the API credits on my Ultra plan. Am I in the wrong place?**

Yes. Claiming happens on claude.ai in a web browser. Where you bought the plan isn't the problem: Max, Ultra, and Team plans purchased through Claude for Android or Claude for iOS are eligible for the monthly Claude API credits.

In the browser, an Ultra or Max subscriber opens **Settings > Billing** and picks a Claude Console organization in the **API credits** section. The usual conditions hold for mobile purchases too, so the plan must be active and in good standing, and a new subscriber must have spent 7 days on an eligible plan.